The page at claude.ai/login is the starting point for creating a new Claude Team organization. A user opens it, types in a work email address, goes through the onboarding prompts and selects the Team plan. The address must be a business one, since public domains such as @gmail.com aren't accepted for the person creating a Team account.